Paperwork and setup ahead of a new employee's first day are the starting point when Claude plans onboarding in the Claude Academy tutorial "Hire and onboard a new team member with Claude". From those pre-start tasks, the plan extends across the first 90 days. Claude does this work in Claude Cowork, after the operations manager in the example has made her hire for the development associate seat.